**Leaving `max_uses` unset on web fetch**

*Omitted `max_uses` from my web fetch tool on the Messages API. What number does it fall back to?*

It falls back to nothing: the parameter is optional and has no default limit. Once you supply a value, it caps how many fetches happen in a single turn:

```json
{"type": "web_fetch_20250910", "name": "web_fetch", "max_uses": 10}
```

Unsuccessful attempts are charged to that allowance too, so with a cap of 10, two failed fetches leave eight. There is also an exception for Resumable Messages, which are in beta. When a turn is resumed with a resumption token, the cap applies to each request separately, and the turn as a whole can make more than `max_uses` calls. Claude Managed Agents offers web fetch without `max_uses`.